Claude for Nonprofits plans, which Anthropic offers to nonprofit organizations, include enterprise-grade security and advanced permissions that help control who can access data. Anthropic states that the plans are configurable to meet SOC 2 Type II, ISO 27001, ISO 42001 and CSA Star compliance needs. More details are available at trust.anthropic.com.